With a sticky note of IDs copied from the Claude Console, a developer at a board-game café chain sits down to tell the Helm install who it should authenticate as. She isn't sure which ID goes where.

The Anthropic Helm chart for MCP tunnels on Claude Platform (research preview, access by request) reads these identifiers from the `api.wif` block of `values.yaml`, where WIF stands for Workload Identity Federation:

```yaml
api:
  wif:
    federationRuleId: "fdrl_..."
    organizationId: "00000000-0000-0000-0000-000000000000"
    # workspaceId: "wrkspc_..."
```

The ID beginning with `fdrl_` belongs to the federation rule and goes in `federationRuleId`. Her organization's UUID goes in `organizationId`. She uncomments `workspaceId` and fills in the `wrkspc_...` value when the tunnel is in a non-default workspace and the rule's service account is a member of that workspace.